**Q: We just launched and all we really have is a website. I have no idea who to pitch. Can the Meerko plugin for Claude help with that?**

The component to look at is first-customers. According to Meerko's listing on the Claude marketplace, first-customers starts from your website and finds 10 companies that could buy from you. It also tells you who to talk to at each of those companies, so the result covers both the businesses and the people to approach. It uses the Meerko MCP server.

Meerko's separate find-leads component has a different starting point: it builds a lead list from your ideal customer, with verified emails. With a website as your main material, first-customers is the one that matches your situation.